**Zones and machines in the Claude for Manufacturing floor schematic**

The floor schematic, the SVG plant-floor drawing in Claude for Manufacturing artifacts, styles zones and machines differently. Zones are `--paper-raised` rectangles, or outline polygons, with a `--line` stroke and the zone name in `--text-sm`, `--ink`. Machines are boxes filled with their state's soft token and stroked with its strong one: `--good`, `--warn` or `--critical`. Three cases fall outside that scheme. *No data*, *OEE N/A* (OEE being overall equipment effectiveness) and *mapping not confirmed* use a `--paper` fill with a dashed `--line` stroke.